A food-truck operator has just approved his posting schedule and wants the artwork now. He has a launch coming and cannot afford a campaign that dies halfway through.

The canva-creator skill in Anthropic's small-business plugin tells Claude to give a pre-flight budget, meaning a count of designs and API calls, before generating. Its gotchas file shows the form:

```
Pre-flight: "8 Canva rows × 3 candidates = 24 designs, ~120 API calls.
Proceed at default 3 candidates per row?"
```

The file says Canva caps usage at 100 requests per minute per token, at about 5 calls per design. Without a budget, the owner can hit quota mid-campaign with no clear recovery path. In the bad example, 4 candidates × 8 rows fire in parallel, about 160 calls go out in 90 seconds, and `RATE_LIMIT_EXCEEDED` appears on post 5.